A used-car search agent checks listings, recall notices and price histories in turn. Its chat window prints only answer text, so shoppers see nothing for a long stretch, and the developer has started inserting canned "still searching" messages.

The Claude API feature that fits is progress updates, the notes that Claude writes between tool calls. They exist only on the Claude models that write them. On those models, the notes come back as thinking blocks, and those blocks are empty by default. A window that prints only `text` blocks therefore looks idle while the agent works.

The fix is for the application to show progress updates, which replaces the canned lines with Claude's own notes. An empty thinking block with a signature is valid, so the agent keeps sending such blocks back like any other.